**Limiting which Linear projects Claude can write to**

Suppose an admin wants Claude, working through Claude Tag, to file tickets for some Linear projects and leave the rest alone. Claude Tag's settings are not where that limit is set; it can be set only inside Linear. The way to do it is to scope the API key to specific Linear teams while creating it, and then give that team-scoped key to the Claude Tag Linear connector.